**Server guidelines for MCP pagination**

The implementation guidelines for paginating servers in the Model Context Protocol (MCP), version 2026-07-28, contain two recommendations, both at the SHOULD level. A server SHOULD provide stable cursors, a cursor being the opaque string token that represents a position in the result set. A server SHOULD also handle invalid cursors gracefully when a client sends one in a list request.